After moving his team's document server to the 2026-07-28 revision of MCP, Tomasz asks to be told about changes to a resource, then searches the recorded traffic for `resources/subscribe` and finds nothing. He suspects the button is broken.

The MCP Inspector is behaving correctly. Its protocol era setting decides which request goes out, and on a modern-era connection (the 2026-07-28 revision) the **Subscribe** button sends `subscriptions/listen` instead of `resources/subscribe`. The request has a filter that carries `resourceSubscriptions`, plus whichever `*ListChanged` opt-ins apply, such as `resourcesListChanged`. Tomasz should search for `subscriptions/listen`, then look for the server's `notifications/subscriptions/acknowledged`, which is the message that confirms the subscription. The older `resources/subscribe` request is what the same button sends on a legacy-era connection, the Inspector's default.